**Q: Before we sync our marketplace into claude.ai, how can I tell which plugins would get dropped, and why?**

Upload the zip to Validate Plugin Marketplace Archive (`POST /v1/organizations/plugin_marketplaces/validate_archive`) in the Claude API and read `plugin_errors` in the report. It has one entry per plugin that a synchronization would skip entirely, each with three fields:

```json
{
  "error": "error",
  "error_code": "marketplace_sync_plugin_missing_manifest",
  "name": "name"
}
```

`name` is the plugin's name as `marketplace.json` declares it, `error` explains the skip, and `error_code` is the stable value to branch on. `marketplace_sync_plugin_missing_manifest` is one example, and more codes may be added. This needs a Claude Enterprise organization: the Plugins API isn't available to Claude Platform (Claude Console) organizations or to organizations with HIPAA readiness enabled.